While reviewing a colleague's pull request for a Claude platform integration, Amara notices two lists of access levels that look almost identical. One has five entries and the other has four, and she wonders whether somebody dropped a line by mistake.

Nothing was dropped. The Claude platform Workspaces API defines two related role types. `WorkspaceRole` has five values, while `NoBillingWorkspaceRole` has four:

```
NoBillingWorkspaceRole = "workspace_admin" or "workspace_developer" or "workspace_restricted_developer" or "workspace_user"
```

The single difference is `"workspace_billing"`, which belongs to `WorkspaceRole` and is absent from `NoBillingWorkspaceRole`. Every other workspace role appears in both types. Amara can approve the two separate lists, and she should check that `"workspace_billing"` is never treated as valid in the code that handles the shorter type.